`usage.input_tokens` on a Claude API response covers only the uncached remainder of the prompt. Tokens written to or read from the prompt cache are counted in separate fields, and the full prompt size is the sum of all three. In Python:

```python
total = (response.usage.input_tokens
         + response.usage.cache_creation_input_tokens
         + response.usage.cache_read_input_tokens)
```

A value of 4K from an agent that has been working for hours means the rest of its prompt was served from cache, so read the sum.